A ski-resort concierge app runs on the Claude API, and its developer has a spreadsheet showing that a cheaper setup answers guest questions just as well. The "model" column was copied from the YAML file that launched each run, and nobody has opened a raw response.

In an eval-driven cost-reduction search, each configuration under test is an arm, and an arm's result is evidence only with wiring receipts. Three are required:

1. The model id is recorded from the API response, not from the config.
2. Usage fields are confirmed present for every case, on an eval surface that reports them.
3. Any auto-retry scoring that passes a case on either attempt is disabled.

The concierge spreadsheet fails the first receipt and has not been checked for the other two. The developer fixes the harness and reruns both arms before acting on the comparison.